**One department's active-member count in Claude Enterprise has been stuck around ten percent for a month. Which admin setting should I change?**

Possibly none. A flat active-member count is a breadth signal, so check access and awareness first, and ask the department's lead what is going on. If members don't know Claude exists or haven't been trained, perhaps because competing priorities delayed their session, the fix is usually enablement rather than a settings change. A replay of the company workshop or a targeted session would address it. The history of the team matters, though. The same low count would call for the opposite interpretation in a team that had access to Claude and then stopped coming back.